Budget season arrives at a company that sells bridge-inspection software, and its lead developer must price an agent that works through long chains of engineering calculations over many steps. Claude Fable 5.2 (`claude-fable-5-2`) fits this work. Anthropic launched it on November 9, 2026, together with Claude Mythos 5.2 (`claude-mythos-5-2`), and both were built for demanding reasoning and long-horizon agentic work.

The two models launched at the same price: $8 USD per MTok (million tokens) of input and $40 USD per MTok of output. At those rates, a job with 2 MTok of input and 0.5 MTok of output costs $16 plus $20, or $36.

Access was the difference. Claude Mythos 5.2 was available only to organizations verified through Anthropic's verification programs, such as the Cyber Verification Program. Without that verification, the developer plans around `claude-fable-5-2`.